Carlos Tan's checks for a logistics tool server all work by launching the compiled server as a separate process. He wants tests that exercise the server inside the same process as the test code, and he is looking for other approaches to testing too.

For servers built on v2 of the MCP TypeScript SDK, the SDK's testing page covers this. It documents further test patterns, among them in-process tests that need no subprocess:

```
https://ts.sdk.modelcontextprotocol.io/v2/testing.md
```

The Node/TypeScript SDK v2 guide in Anthropic's mcp-builder skill points there from its section on verifying a server. The guide's own sample self-check is the subprocess kind, starting `dist/index.js` through `StdioClientTransport`, so the testing page is where Carlos goes for the in-process variety. The `.md` address is the markdown version of the page, as with every page of the v2 documentation.